**When compliance review and Google data controls reached TypeScript**

Working with compliance review cases, notices and items from TypeScript became supported on 2026-11-24. The release of that day also covered data controls managed by Google, once for user profiles and once for Google Cloud projects. Its version number in the Anthropic TypeScript SDK is 1.14.0.